An event-ticketing startup discovers a bug in its account-creation code a day after new users began registering while adding its connector in Claude. The on-call developer wants the prompt to stop appearing until a fix ships.

The prompt is the **Continue with Claude** dialog box from sign-up from your connector, part of the signing in with Claude beta. The way to turn it off is to contact Anthropic support.

The change isn't immediate. Turning the dialog box off takes about 2 hours, matching the roughly 2 hours it takes to reach users after the connector's status becomes **Live**. The developer should expect that people adding the connector may still see the dialog box during that window. While it is off, the connector's test page on claude.ai remains the place to check the fix, since it shows the dialog box at each click of **Connect** or **Test again**.